**Four tasks in a brewery app**

A craft brewery's internal app calls `claude-opus-5` on the Claude API for four jobs: scaling a recipe to a larger tank, fixing the script that logs fermentation readings, tagging each beer as ale or lager, and pulling a supplier's phone number from a pasted list. The developer wants to know which ones improve when the model works things out first.

The feature is thinking, the work Claude does ahead of its answer. It pays off most where the answer depends on steps, as in math, coding, analysis, and agent work. Recipe scaling is math and the script fix is coding, so those two are the strong candidates.

The style tag is a short label and the phone number is a lookup. Such tasks gain little, and Claude thinks little about them. Quality testing of thinking belongs on the first two jobs.